To switch a meeting into a custom immersive layout with participants' backgrounds removed by AI segmentation, a Zoom App sets the view to `'immersive'` and the default cutout (the shape applied to participant video) to `'person'`. In the Zoom plugin's immersive-mode guide, the person cutout corresponds to Team and the rectangle cutout to Presentation. Leaving the mode takes `zoomSdk.closeRenderingContext()`, while entering it takes the Zoom Apps SDK's `zoomSdk.runRenderingContext()`:

```javascript
await zoomSdk.runRenderingContext({ view: 'immersive', defaultCutout: 'person' });
```